The overnight prospecting skill, which Anthropic's business development team runs in Claude across a rep's accounts, keeps a small memory file and ledger to prevent repetitive or duplicative work. Each business development rep (BDR) can give feedback on Claude's results, and that feedback feeds back into the skill. John Albert said in his August 7, 2026 article that this makes the workflow increasingly useful over time.